Denials and pauses that the server applies to tool calls are recorded on the tool-use events of a Claude Managed Agents (beta) session. Go through the `agent.tool_use`, `agent.mcp_tool_use`, and `agent.custom_tool_use` events, and for a multiagent session repeat the listing for every thread. The field to read on each event is `evaluated_permission`, whose casing depends on the SDK language:

```text
evaluated_permission   base name
evaluatedPermission    Java, PHP
EvaluatedPermission    C#, Go
```